Will a variable such as `totals`, assigned in Python during one Claude API request, still be bound in the next? Passing the earlier container ID back is necessary but not enough. The requests also need programmatic tool calling, in which code in the sandbox calls the request's other tools, and a code execution tool version of `code_execution_20260120` or newer, such as `code_execution_20260521`. When all three hold, the interpreter state persists across requests. On Claude Haiku 4.5 this REPL state persistence isn't available with any version.